**Q: We're rolling out user profiles for our Claude-based product. I was going to create one for each of our engineers and support staff too, just to be thorough. Good idea?**

Skip that step. Don't create user profiles for your own employees. A user profile is an opaque identifier meant for an end customer, meaning a company or person outside your business who uses Claude through your product or service. Its purpose is to let Anthropic tell those customers' traffic apart. When your engineers or support staff use Claude as part of your own company's usage, those requests need no user profile at all. Limit profile creation to the customers you serve.